The example workflow of the scvi-tools skill, in Anthropic's Bio-Research plugin, chains five scripts in a fixed order. It begins with `validate_adata.py`, which validates the input data. Next, `prepare_data.py` prepares the data through quality control (QC) and highly variable gene (HVG) selection. `train_model.py` then trains the model, `cluster_embed.py` clusters and visualizes the result, and `differential_expression.py` finishes with differential expression.